**Gusto `record_time` on native tracking**

`record_time`, Gusto's tool for writing time entries, has extra requirements under native time tracking, according to the connector notes in Anthropic's small-business plugin. An `update` also requires `job_uuid`. An `add` for a worker who holds several jobs refuses with `ambiguous_job` until one job is chosen. For a contractor, `job_uuid` is omitted. The native response contains no resulting hours, so the write is confirmed by reading `list_time_records` again. A contractor's re-read shows the hours with blank clock times, which is success, and the entry should not be written again.